Three tool names, `PostProjectSearch`, `GetProjectBinders` and `GetProjectSearchResult`, make up the tool list of one entry in the Claude marketplace on claude.com. That entry describes an integration for searching and exploring a user's database from inside Claude. All three tools belong to the listing for Everlaw, which connects an Everlaw database to Claude.